**Where Claude Desktop gets model names, descriptions and effort options**

In Claude for Government, Claude Desktop used to look to `downloads.claude.ai` for model names, model descriptions and effort options. On app releases that support the newer setting, the request goes to the Claude for Government host instead, and a host without a copy leaves the app on its existing data. The data in question is Anthropic's published model catalog, and the switch of location was announced in release 2026.09.15.1.